An operations engineer at a municipal water utility's software group needs a table with one row per Claude model, showing tokens and spend from Claude Code. Asking colleagues which model they picked has produced only rough answers.

Each record from the Claude Code Analytics API, an Admin API endpoint, contains a `model_breakdown` array with an entry for each Claude model used. An entry gives the `model` identifier, four token counts (`input`, `output`, `cache_read`, `cache_creation`) and an `estimated_cost` for that model:

```json
{
  "model": "claude-opus-5-6",
  "tokens": {"input": 100000, "output": 35000,
             "cache_read": 10000, "cache_creation": 5000},
  "estimated_cost": {"currency": "USD", "amount": 113}
}
```

To build the table, he loops over every record's entries and sums by `model`. The cost `amount` is an estimate in US cents, so 113 means $1.13.